**A books-and-records archive for advisers and broker-dealers using Claude**

Advisers and broker-dealers have recordkeeping and supervision obligations to meet as they adopt Claude. A compliant books-and-records archive with automated surveillance, holding captured Claude conversations and activity, addresses those obligations and is offered by Hadrius, the agentic compliance infrastructure for firms regulated by the SEC and FINRA. Hadrius is among the Claude Compliance API integrations. That Anthropic API provides conversation content for Claude Enterprise, whereas Claude Platform customers get activity feed events without prompts or model responses.